**Catching a drifted face before video generation**

A face that has drifted in an edited reference image should be caught before that image goes to Seedance 2.0. The quickdesign plugin notes that nano-banana-2 occasionally drifts the face on hard angle changes. For this reason, its UGC video pipeline instructs Claude to confirm that the edited picture still shows the same person ahead of submitting the segment, and to produce the edit again whenever the face has changed. This identity-preservation check applies to the nano-banana-2 edits used as segment references.